**Clearing old gateway pods after an MCP tunnel CA change on Helm**

No old pod should be left before you test a Claude Enterprise MCP tunnel whose supplied server certificate now comes from a new certificate authority (CA). On a Helm install, the first command below restarts the deployment and the second lists the gateway pods. Repeat the work for every cluster, and move on only after the rollout finishes and old pods are gone from the list. This is the Helm form of the step "Stop serving the old certificate".

```bash
kubectl -n mcp-tunnel rollout restart deployment/mcp-tunnel
kubectl -n mcp-tunnel get pods -l app.kubernetes.io/component=gateway
```